The developer of a patent research tool has enabled background fan-out on an agent and now searches the SDK for a method that launches the parallel job. There is none to find.

In Claude Managed Agents (beta), a workflow run is the server's background execution of a program, written by the agent, that runs many agents. Starting one takes no additional API call. The developer describes the work in a `user.message`, and the agent determines whether and when to start a run. Instructions in that message or in the system prompt influence the choice, for example: "When asked to compare more than a few patents, start a workflow run."

Permission policies don't gate the start of a run. They apply to the tools that the run's agents call. Dynamic workflows need the `multiagent_20261001` type, which isn't available on Amazon Bedrock.